The default value of `ending_at` on the Claude Enterprise Analytics API cost and usage endpoints is the earlier of two moments: the current time, or 31 days after `starting_at`. It applies when a request leaves `ending_at` out. The resulting range can reach beyond `data_refreshed_at`, the timestamp included in cost and usage responses. Data later than that timestamp is incomplete, and data from before it might be incomplete as well.